**Summarizing a conversation without pausing it**

An application that wants a summary of a long Claude conversation without holding up new turns needs three things: the Messages API, a supported model, and the `compact-2026-09-04` beta header. Only select models are supported, and the status is beta. This Python SDK code submits the summary request for the message list `history` to a worker thread:

```python
from concurrent.futures import ThreadPoolExecutor
import anthropic

client = anthropic.Anthropic()
executor = ThreadPoolExecutor(max_workers=1)
pending = executor.submit(
    client.beta.messages.create,
    model="claude-opus-5-6",
    max_tokens=16000,
    betas=["compact-2026-09-04"],
    messages=history.copy(),
    compaction={"type": "summarize"},
)
```

The feature is named background compaction, often called async compaction.